Priya maintains a large payments service and uses Claude Code on her company's Team plan. Last winter she split long refactoring jobs into several short sessions, because the biggest context window was tied to extra usage and her manager had not turned that on. The context window is the amount of conversation and code the model can hold at once.

That habit was worth revisiting after Claude Code 2.1.75, released on March 13, 2026. The release made the 1M context window for Opus 4.6 the default for Max, Team and Enterprise plans. Before that version, the 1M window for Opus 4.6 required extra usage. The change named only those three plans and only Opus 4.6. Priya can confirm that her installation includes it by running:

```
claude --version
```